Jumping to a definition, finding every reference and searching for symbols are three things a developer can get for `.php` files in Claude Code. Completion of code, help with signatures and diagnostics delivered in real time round out the set. All of these are features of PHP LSP, the Claude marketplace plugin built on the Intelephense language server.